In-house counsel has ten minutes before a launch meeting and a review covering dozens of packages. She wants the known traps at the top, not buried in package-by-package detail. Step 5 of the `/oss-review` skill, part of Anthropic's claude-for-legal ip-legal plugin, tells Claude to call out five failure modes in a top-of-memo section.

They are unknown licenses, which are marked "needs review"; license files that conflict with file headers, where both are read and the conflict is reported; incompatible license combinations; non-OSI licenses posing as open source, meaning source-available terms like SSPL or BUSL; and license changes, where an earlier version was permissive and the current one is source-available. In the memo these flags come right after the bottom line and ahead of the per-package blocks, so she sees them before anything else in detail. The memo remains a draft for attorney review.